A fresh agent appearing each time a Claude Managed Agents script executes signals the product's #1 anti-pattern: one-time setup mixed into per-run code. It happens when `agents.create()` sits unprotected in the same block as `sessions.create()`. The usual structure separates setup from runtime and has the runtime load a saved agent ID. If a single Python file is required, creation should happen only while no ID is set in the environment, which is achieved by wrapping it in `if not os.getenv("AGENT_ID"):`.